**Why `/feedback` can report being disabled by policy for seven days**

For up to seven days, Claude Code's `/feedback` command can answer that your organization's policy has disabled it. This follows an organization's refusal of a report sent from the `/feedback`, `/bug`, or `/share` dialog. The refusal shows up as `Couldn't send feedback` with an organization-related sentence after the colon, for instance `Feedback collection is not available for organizations with custom data retention policies.` or `Feedback has not been enabled for your organization.`